Priya builds a desktop host application that sends long report-generation jobs to MCP servers. When a user says "my quarterly report never showed up", she finds a bare identifier in her logs and cannot tell which operation it belonged to or how far it got.

SEP-1686 (Tasks), a Model Context Protocol proposal created 2025-10-20, puts logging duties on the requesting side too. Requestors, the parties that send task-augmented requests, SHOULD log task lifecycle events for debugging and audit purposes. They SHOULD also track task IDs along with the operations those IDs are associated with. For Priya, that means recording each task ID next to the call it wraps, such as the tool name, and logging the lifecycle events her app observes.

These recommendations describe the experimental tasks feature shipped in the `2025-11-25` specification; later protocol changes are not reflected in the proposal.